**`zak`, `tk`, `obfToken`: when does a Zoom Client View join need which?**

Each authentication parameter of `ZoomMtg.join()` in the Zoom Meeting SDK Web Client View is a string tied to its own condition. `zak` is the host's Zoom Access Key, and it is required when the user starts the meeting as host. `tk` is the registrant token, needed when registration is required. `obfToken` is the App Privilege Token, required from March 2026 onward. A fourth parameter belongs to the same group: `userEmail`, the user's email, is required for webinars. Add fields such as `zak`, `tk` and `userEmail` only when they hold real values, since passing `undefined` for some optional fields can cause runtime join errors.